**My understanding is that I won't need a developer to write integration code to connect Claude to nCino. Is that correct?**

Correct. According to its Claude marketplace listing, the nCino MCP connects with no custom integration code. It is built on the open Model Context Protocol, the MCP in its name. Once connected, administrators can manage and troubleshoot their nCino configuration by talking with Claude instead of clicking through the console, without anyone having first built a custom integration between Claude and the nCino environment.